Before she writes any integration code, Amara, an IT administrator at a games studio, wants to see from her terminal what a single day of her organization's Claude Code activity looks like as raw data.

One curl command against the Claude Code Usage Report does it. This beta endpoint of the Claude API returns daily aggregated usage metrics for Claude Code users:

```bash
curl -G https://api.anthropic.com/v1/organizations/usage_report/claude_code \
    -H 'anthropic-version: 2026-10-21' \
    -H "Authorization: Bearer $ANTHROPIC_API_KEY" \
    -d 'starting_at=2026-07-01'
```

The request is a GET, and `starting_at` is a required query parameter naming the one UTC day to report, here July 1, 2026. The key from the environment variable `ANTHROPIC_API_KEY` travels as a bearer token in the `Authorization` header. The `anthropic-version` header, set here to `2026-10-21`, is optional for this endpoint.